A dashboard for a surf school's lesson-recap app counts started, approved, and failed Claude connections, all measured at the return page. The numbers never add up, because some attempts simply vanish.

In Claude Platform OAuth (in beta), errors reach the app's redirect URI as four query parameters: `error`, `error_description`, `state`, and `iss`. Two standard RFC 6749 values are worth counting separately. `access_denied` means the person declined or can't approve the request. `server_error` means `auth.claude.com` failed to process it, so ask the person to try again.

One cause of vanished attempts never touches the redirect URI. If the `request_uri` from the pushed authorization request has expired or was already used (it lasts 10 minutes and is single use), `auth.claude.com` displays an error page and doesn't redirect the browser. The app must then start over with a new pushed authorization request.